A thinking block is the part of a Claude API response that carries the model's thinking, and those from Claude Opus 5.6 or Claude Sonnet 5.6 have limited portability. They do not carry to earlier models. They are also scoped by account: a block works in the account that produced it or in an account linked to that one, and in no other account.